# Reference card: four timeouts on a self-hosted Claude Managed Agents server

A self-hosted Claude Managed Agents server times three kinds of connection: calls to the model, calls to tools on MCP servers, and the event streams that clients open to follow a session.

| Setting | Environment variable | Default |
| --- | --- | --- |
| `limits.model_call_timeout` | `CMA_LIMITS__MODEL_CALL_TIMEOUT` | `20m` |
| `limits.stream_idle_timeout` | `CMA_LIMITS__STREAM_IDLE_TIMEOUT` | `5m` |
| `limits.mcp_call_timeout` | `CMA_LIMITS__MCP_CALL_TIMEOUT` | `4m` |
| `limits.event_stream_idle_timeout` | `CMA_LIMITS__EVENT_STREAM_IDLE_TIMEOUT` | `10m` |

Model calls have two clocks. `limits.model_call_timeout` measures the whole call, with retries counted inside it, and the server cancels the call when the time is spent. `limits.stream_idle_timeout` measures silence: when the response has delivered nothing for that long, the server abandons that attempt. A response that keeps delivering data never trips the idle clock, but it's still subject to the 20-minute default for the full call.

An MCP tool call has a single clock. Once it has run for `limits.mcp_call_timeout`, the server gives it up, so a tool that needs six minutes doesn't fit the default of four.

The last setting faces the client. When an event stream has carried no event for `limits.event_stream_idle_timeout`, the server closes it. The value has to be greater than zero, so `0` isn't a way to disable it.

Two of the names are easy to mix up. `limits.stream_idle_timeout` concerns the model's response to the server, and `limits.event_stream_idle_timeout` concerns the server's events to a client. If a client is disconnected after ten quiet minutes, the second one is the setting to look at.